Keeping answers about ARAG insurance tied to official information is the stated reason for how one Claude connector is put together. Its marketplace listing says that it draws on ARAG-approved product information, leads the user through guided qualification, and has access to ARAG's pricing services. The connector that combines these three elements is ARAG Spain Insurance Products, also called the ARAG Spain connector.